Devon wiped his conversation with `/clear`, started fresh, and soon saw Claude Code's `Autocompact is thrashing` error again. That error appears when the context refills to the limit right after automatic compaction, several times in a row. He can't tell whether his new work or his setup is using the space.

The `/context` command answers this. Devon runs it and compares the `Messages` row with the rows above it.

If `Messages` is the largest row, a file or tool output in the new conversation is refilling the window. He should have Claude read the file in smaller chunks, run `/compact` with a focus that drops the large output, or move the work to a subagent with a separate context window.

If the other rows together are larger, what loads at session start leaves too little working room, so he should trim what loads at startup.